**Q: Did Lovable really evaluate Claude Opus 4.6 on nothing but "vibe checks"?**

No, vibe checks were one of two tracks. According to Anthropic's February 9, 2026 article, Lovable's early access testing of Claude Opus 4.6 included design benchmarks and complex task evals, which gave the team a structured picture. The second track was what Lovable calls "vibe checks": engineers build apps with the new model to feel where it is stronger and where it breaks. The team that manages models and evals ran the benchmarks while engineers booked time for the hands-on building. Engineering lead Alexandre Pesant said, "It's always a bit of a race to discover the new rough edges."